Anthropic Interviewer, a research survey tool available on consumer products such as Claude Free, Pro, and Max, collects responses that Anthropic may use for research and improvements. The participant's account information may be used for the same two purposes. These terms apply to Anthropic Interviewer sessions that were completed on or after September 29, 2026.